**Q: Which part of the Dx Xaf plugin deals with saving, updating, and deleting objects in an XAF app?**

That work belongs to devexpress-xaf-business-logic, a skill in Dx Xaf, the Claude marketplace plugin for DevExpress XAF (eXpressApp Framework). The skill implements XAF CRUD operations and business logic with IObjectSpace, where CRUD means create, read, update, and delete. Its description says to use it when creating, reading, updating, or deleting objects, when calling CommitChanges, and when handling ObjectSpace events such as Committing and Committed. For applications where the XPO ORM is detected, the plugin also has a sub-skill named devexpress-xaf-business-logic-xpo with XPO-specific patterns.